**curl call for Stream Session Thread Events on Amazon Bedrock**

Stream Session Thread Events, a beta Claude Managed Agents endpoint on Amazon Bedrock, can be called with curl by signing the request with AWS SigV4. The `--aws-sigv4` option names the region and the `bedrock` service, `--user` carries the AWS access key ID and secret access key, and the `x-amz-security-token` header carries the session token.

```bash
curl https://bedrock.$AWS_REGION.amazonaws.com/anthropic/v1/sessions/$SESSION_ID/threads/$THREAD_ID/stream \
    -H 'anthropic-version: 2026-10-21' \
    -H 'anthropic-beta: managed-agents-2026-04-01' \
    --aws-sigv4 "aws:amz:$AWS_REGION:bedrock" \
    --user "$AWS_ACCESS_KEY_ID:$AWS_SECRET_ACCESS_KEY" \
    -H "x-amz-security-token: $AWS_SESSION_TOKEN"
```